Snow depth used to be written into the prompt of a ski-school booking assistant on every request. An engineer has now fixed that: the prompt is constant and fresh conditions are appended as new messages. She plans to switch all chats over tonight, reasoning that a bug fix cannot hurt.

It can. With preserved thinking on the Claude API, the prefix check compares the conversation before each replayed `thinking` block with what the block's signature recorded. The cleaned-up `system` differs from what open chats last sent, so the fix that makes the code append-only is itself a change for them. Ship it like any release touching `system` or `tools`: new chats get the new versions, and open chats keep those of their last successful request. Safety changes, and required deletions of secrets, injected text or personal data, are the exceptions that also reach running chats.